One team on Claude Platform builds on Claude Opus 5.6, a highly capable model, and turns to efficiency later. Another team builds on something faster and more cost-effective, such as Claude Haiku 5.5, and stays there unless a particular missing capability requires an upgrade. Both are following a general method for picking a first Claude model to test. The first team's method is called capability-first, and the second team's is called efficiency-first.